**Looking at the Claude Office add-in's storage on Windows, I see folder names ending in `_ADAL` and `_LiveId`. What do those mean?**

They identify which Office account the data belongs to. On Windows, the storage path for the Claude Office add-in includes the signed-in Office account:

```
%LOCALAPPDATA%\Microsoft\Office\16.0\Wef\webview2\<account>\2\[n]\EBWebView\
```

The `<account>` part is a GUID with a suffix. A GUID ending in `_ADAL` is a work or school account, while one ending in `_LiveId` is a personal Microsoft account. Since the account is part of the path, each account has its own folder, and the add-in reads the one for whichever account Office is signed into.